**I'm curious about timing. Once the Inference hooks breaker trips, how soon and how often is our server retried, and does a real user's message get used as the probe?**

No user request is involved. Three minutes after the circuit breaker trips, Anthropic begins sending your AI security server a background test request, at most about once per minute. A valid allow or deny verdict resets the breaker. Any other result leaves it tripped and the probing continues, provided your Inference hooks settings haven't changed since the trip.

One detail matters for Claude Enterprise organizations whose server handles only files (file checks are in beta): the test request is a prompt. Such a server still has to answer it with a valid verdict for automatic recovery to succeed.